Users of a market research app switch on a "go deep" toggle, then still have to type "use multiple agents" in every message. The developer wants the toggle to count as permission for as long as it stays on.

Anthropic's orchestration mode example for the Claude API calls this standing consent and puts it in the description of its custom `Workflow` tool, which runs subtasks as parallel agents. The Python text reads:

```python
"Standing consent: while a system message confirms orchestration mode is on, that "
"opt-in is standing. Author and run a workflow for every substantive task by default, "
"and lean toward verifying findings adversarially. Work solo only on conversational "
"turns or trivial mechanical edits. When a system message says the mode is off, "
"revert to the opt-in rule above."
```

The toggle sends a mid-conversation system message, on models and platforms that support those. After an off message, the opt-in rule returns, so a workflow needs the user's explicit request.